Suppose a reviewer builds a spreadsheet of what a Claude Enterprise custom role grants, one feature per permission row. That total comes out too low if the role holds a blanket grant, because the Admin API reports such a grant as a single unexpanded row standing for all features or all stable features. The opposite error is to treat that row as unlimited, since it never includes model access, `permission_`-prefixed admin-panel permissions or `inference_hooks_inspection`. The rows to watch for have resource type `organization` and action `capability_access_all` (all features) or `capability_access_all_ga` (stable features).